If none of the example remote MCP servers that Anthropic lists for the Claude API's MCP connector covers the service a developer needs, a much larger selection exists elsewhere. Hundreds of additional servers that use the MCP protocol can be found on GitHub. The address to browse is https://github.com/modelcontextprotocol/servers, the `servers` repository under `modelcontextprotocol`.